Elena, a platform engineer at a consulting firm, is planning two small tools. One only displays which Zoom notifications the firm currently receives. The other lets her change that list from a script. She needs to know which permission each tool requires.

These permissions are called scopes, and the notifications are webhooks, which Zoom sends to an endpoint in real time. The webhooks subscriptions reference in the Zoom plugin, found in Anthropic's knowledge-work-plugins repository, names two required scopes. `webhook:read:admin` is required to view webhook settings, and `webhook:write:admin` is required to modify them. Elena's display tool therefore needs `webhook:read:admin`, and her editing script needs `webhook:write:admin`. The same reference shows `GET /webhooks/options` for getting a subscription and `PATCH /webhooks/options` for updating one, which correspond to the jobs of her two tools.